**The removed `budget_tokens` parameter and its replacement**

In the Claude Messages API, `budget_tokens` gives extended thinking a fixed token budget. It has been removed on Claude Opus 4.7 and later, Claude Sonnet 5 and later, and Claude Fable / Mythos 5, 5.1 and 5.2. These models do not skip over the field: a request that includes it is rejected with a 400 error. Adaptive thinking takes its place, and the `thinking` object for it carries no budget:

```json
"thinking": {"type": "adaptive"}
```